# Four checks compared: scoring summaries in the claude-cookbooks Promptfoo suite

Promptfoo, the evaluation tool used by the summarization guide in Anthropic's claude-cookbooks repository, offers various built-in test types and also lets users define their own. The summarization suite uses both routes: three custom evaluations written as Python scripts, and one out-of-the-box test, the contains method.

| Check | Origin | What it does |
|---|---|---|
| `bleu_eval.py` | Custom | Implements the BLEU (Bilingual Evaluation Understudy) score, which measures similarity between machine-generated text and reference texts |
| `rouge_eval.py` | Custom | Implements the ROUGE (Recall-Oriented Understudy for Gisting Evaluation) score, which assesses summarization quality by comparison with reference summaries |
| `llm_eval.py` | Custom | Holds metrics that use language models to assess aspects such as coherence, relevance or factual accuracy |
| contains method | Built into Promptfoo | Serves as the suite's single out-of-the-box test |

BLEU and ROUGE have something in common: each is defined against a reference. They differ in framing. BLEU is described as a similarity measure between generated text and reference texts in general, while ROUGE is described specifically as a measure of summarization quality against reference summaries.

The `llm_eval.py` script takes a different approach from the other two custom scripts. Its metrics have language models do the assessing, and the examples given for what they assess are whether the generated text is coherent, relevant or factually accurate.